**What changed about reviewing diffs in Claude Code's VS Code chat tabs? The little trash can is gone.**

Claude Code 2.1.336 replaced it. Each change in a proposed diff used to carry a trash icon, and the VS Code extension now shows a chevron in its place. The chevron folds the bar, and the gutter icon unfolds it again.

Two changes to chat tabs arrived in the same version. A diff's Accept and Reject icons, along with the matching commands, work after you click into the diff. Pressing Ctrl/Cmd+W while you are in the chat closes the chat.